**Is there somewhere I can look at what my MCP server returns for a resource, including its content type?**

Yes, the MCP Inspector has a Resources tab for that. Resources in MCP (Model Context Protocol) are data that a server exposes for direct inclusion in prompts, and the Resources tab lets you read them from the server and see the result.

In the Claude Academy example, reading `docs://documents/report.pdf` in that tab returns the `mimeType` "text/plain" together with the report text. The URI ends in `.pdf`, yet the server reports plain text for this resource. The `mimeType` is the value that an MCP client checks to decide whether to parse the content as JSON or return it as-is.